**Handover note: our second EFS workspace shares a bucket with the first**

Yesterday I turned on Enterprise Frontier Safeguards (EFS, in beta) for our second workspace on Claude Platform on AWS. It isn't cleared for real traffic yet, and here is why.

For the first workspace, the check was simple. We sent test requests with no sensitive data and watched the bucket selected under **Sealed Safety Data storage**, the setting for where Anthropic sends prompts, responses and model reasoning encrypted in its own format. New objects under `slab/` or `safeguards-data/slab/` told us that the selection had taken effect. We then let 10 minutes pass after the first new object, sending only those test requests in the meantime, and only then opened the workspace to real traffic.

That evidence doesn't work this time. The first workspace already sends data to the same bucket, so new objects there don't show that the change for the second workspace took effect. In this situation you ask the Anthropic account team before sending real traffic. I've written to them and am waiting for an answer.

One check is left for you. Open the Workspaces page in the Claude Console (platform.claude.com/settings/workspaces), select the new workspace, and look at **Cases, transcripts** under **Data retention**. It should name the bucket that I chose under **Safety Case and Transcript storage**, where Anthropic sends Transcripts and Safety Cases for our team to read.

- If it reads **Not copied to your storage**, go to the workspace's Data retention page, select the bucket under that setting, and click **Save**.
- If the entry is absent or names a different bucket, add that to the thread with the account team and hold real traffic.